Suppose a travel-itinerary builder rewrites both its flight-search tool and an earlier traveler message between two calls. Its developer asks the Claude API what broke prompt caching and expects a complete list of differences, like a code diff.

Cache diagnostics answers more narrowly. When a request passes the previous response's `id` as `diagnostics.previous_message_id`, the API rebuilds a fingerprint (hashes and token-count estimates) for the new request and compares it with the fingerprint stored for the earlier one. It then attaches a `diagnostics` object to the response that describes the first point of divergence.

The developer should read the result as the earliest place where the two requests differ. A practical routine is to fix that difference, keep sending the `diagnostics` object on every turn, and see what the following comparisons report.